The S&P Global Plugin, a partner-built plugin in Anthropic's anthropics/financial-services repository, follows the Claude Cowork standard for plugins. Its skills are built on open standards (MCP) and are designed to work across AI platforms and agent frameworks. According to its README, all of the skills and the underlying data layer are platform-agnostic, and the README adds: "If you want to use these skills in another environment, please do."